An IT administrator at an Enterprise organization approved several tools for Claude Desktop inside the app, yet employees see none of them on their managed laptops.

The likely cause is system policy. Enterprise policy controls at the user-machine level override the in-app controls for desktop extensions (packaged local MCP servers), meaning both the blocklist and the allowlist. To rely on an in-app control, the administrator checks these two policy settings on the machines:

```
isDesktopExtensionEnabled
isDesktopExtensionDirectoryEnabled
```

Neither may be set to "false". When they are not, the allowlist can populate the registry of available extensions. If either is "false", the machine policy takes precedence over whatever was approved in the app.